**The escaping rule and its exception (Python)**

The escaping rule for third-party text on the Claude API has two substitutions: `<` becomes `&lt;` and `>` becomes `&gt;`. Apply them before the text goes into a tool result. In Python:

```python
def escape_brackets(text: str) -> str:
    return text.replace("<", "&lt;").replace(">", "&gt;")
```

Skip the step for text that Claude must see exactly, such as source code that it edits. Escaping lowers prompt injection risk in agents with async tools, but it is not a full defense, so approvals for risky steps are still enforced in your own code.